`relay authenticated` is the log message that allows removal of the old tunnel client during a Docker Compose connect token replacement for a Claude Enterprise MCP tunnel. With `OLD` and `NEW` holding the two container IDs, this waits 5 seconds and checks the new client's logs:

```bash
sleep 5; docker logs "${NEW:?}" 2>&1 | grep "at capacity" ||
  { docker logs "$NEW" 2>&1 | grep "relay authenticated" && docker stop "$OLD" && docker rm "$OLD"; }
```

Continue on `relay authenticated`. Rerun on empty output. On a second empty result or `at capacity`, remove the second tunnel client.